A developer of a hiking-trail recommendation bot likes to see his systems' data in cloud accounts that he runs himself, and he asks whether the safety data from a Claude workspace can go there too.

Customer-owned storage does this. It belongs to Enterprise Frontier Safeguards (EFS), a program in beta and available under your agreement with Anthropic. With it, a workspace's Sealed Safety Data is kept in a bucket in your own cloud account. The setup has three broad stages: he creates the bucket, connects it in the Claude Console, and confirms that Sealed Safety Data arrives in it.

One decision comes first. For an Amazon S3 bucket, the first use ties the bucket, its name, its key, and its roles to a single Anthropic organization. He should treat that tie as permanent and check that he is working in the intended organization.